The callback handler of a fleet-maintenance reporting tool reads only the `error` value and shows one generic message for each failed link. A trucking manager has now retried three times, picking the same Claude organization on every attempt.

Reading `error_description` as well would have ended the loop. The tool uses linked billing, the Claude Platform beta that ties a customer's Claude organization to an app. The manager's redirect carried `access_denied` with this description:

```
the request cannot be approved for this organization
```

That wording differs from the ambiguous `the user declined the request` and has a single meaning: the organization the person selected can't approve this app. The handler should branch on it and ask the manager to select another organization, sending him back to approve with a new pushed authorization request.